Dana writes mostly JavaScript for a logistics startup. She has sent a few requests to Claude and now wants to learn how to handle large files and long agent runs, but she has never built an agent and only reads Python slowly. She wonders whether she is ready for the Claude Academy course on giving Claude the right context.

She meets the first requirement, which is having made a first request already. Her Python is also enough: the course's code is Python, and reading it is all that is needed.

The gap is the agent lessons, which assume knowledge of tool calls and the agent loop. Claude Platform 101 teaches both, so Dana should take that course before she reaches the agent lessons.